`/rooms/{roomId}` is the Zoom Rooms API path for one individual room, with `{roomId}` standing for that room's identifier. According to the Rooms endpoint reference in the Zoom plugin for Claude (anthropics/knowledge-work-plugins), it accepts three methods. `GET` returns the Zoom Room's profile (`getZRProfile`), `PATCH` updates the profile (`updateRoomProfile`), and `DELETE` deletes the room (`deleteAZoomRoom`). The base URL is `https://api.zoom.us/v2`.

```
GET    /rooms/{roomId}   getZRProfile
PATCH  /rooms/{roomId}   updateRoomProfile
DELETE /rooms/{roomId}   deleteAZoomRoom
```